"Can we try it now, or do we wait until it's standard?" a product manager asks the developer of a genealogy research assistant. They have heard that a cheaper Claude model can get strategic guidance from a stronger one while it works through long chains of records.

They can try it now. Claude Platform has beta headers, which give developers access to experimental features and new model capabilities before those become part of the standard API. The capability in question is the advisor tool, where an executor model consults a higher-intelligence advisor model mid-generation, and it is in beta.

Its header is `advisor-tool-2026-03-01`, listed for the Messages API. The developer sends that header with the request and adds a tool of type `advisor_20260301`, with the advisor model, to `tools`. The header value and the tool type are spelled differently, so each should be copied exactly.